**Written memory**

Written memory is Claude writing a note in one conversation and having that note inserted into context before the user's first message in a later conversation. It lets Claude remember a stated preference in a brand new session, without the earlier conversation's full context. Written memory is distinct from parametric memory, which is knowledge stored in the model's weights during training.